The whole-application user profile path for Enterprise Frontier Safeguards (EFS), in which one approved user profile covers an entire application, is meant for Claude Platform. Cloud platforms have a different first step: ask your account team before you create any user profiles. Claude Platform on AWS counts as a cloud platform for this rule, so the account team conversation comes first there too.